**Avoiding `SIGPIPE` in an orphaned Claude Code runner hook**

`SIGPIPE` can end a hook that writes to the log pipe after a Claude Code self-hosted runner has been force-exited and the pipe has closed. This arises on a bare host whose init process adopts orphaned processes: nothing signals the hook, so it runs on unsupervised and no timeout limits it anymore. Sending output to a file of its own is the fix for a `post-session` hook that must outlast a forced runner exit there. The runners belong to self-hosted environments, available in public beta to Team and Enterprise plans.